For a hook-persisted variable to reach PowerShell commands in Claude Code v2.1.296 or later, its value has to be something Bash would take literally. Single-quoted text qualifies. Double-quoted text qualifies when each `$`, backtick, or `"` inside has a backslash before it. Unquoted text qualifies when it contains only letters, digits, and `_ @ % + = : , . / -`. These parts may be combined in one value. The line in `CLAUDE_ENV_FILE` must begin with its single assignment, spelled `NAME=value`, `export NAME=value`, or `declare -x NAME=value`. Apart from blank lines and `#` comments, every line has to meet these rules.